`/deep-research <question>` is a Claude Code command implemented as a workflow. Given a question as its argument, it fans out web searches on that question, fetches the sources it finds, cross-checks them, and synthesizes the results into a report with citations. The question is typed directly after the command name at the start of the message.

```
/deep-research how do popular job queues handle retries?
```